Halfway through a literature review, a doctoral student in history finds that her sources contradict one another. She doesn't want a tidy summary that hides the disagreement, and she doesn't want an assistant that accepts whatever she proposes.

Anthropic's higher education page describes Claude as "built for university rigor", and it names her task, synthesizing sources for a literature review, alongside working through a problem. In such work, Anthropic says, Claude engages with complexity without simplifying it away.

The company lists three behaviors. Claude pushes back, it asks follow-up questions, and it helps users develop arguments that they couldn't have reached alone. By that account, the student should expect to be questioned about how she reads the conflicting sources as she builds her argument.